**Three example topics of the MCP Financial Services Interest Group**

The charter of the Financial Services Interest Group (FSIG), part of the Model Context Protocol (MCP) community, names three topics relevant to MCP adoption in financial services and pairs each with a sample discussion question.

*Auditability and operational control* is about what a financial institution needs to know about an MCP tool call in order to review an action or investigate an incident. Its sample question concerns a failure at an awkward moment: an order has been submitted, the connection then drops, and the group asks what the client can establish about the outcome.

*Data lineage and citation* deals with tracing financial data returned through MCP back to where it originated, and with preserving citations when that data is presented. Here the question is posed from the reader's side. Given a reported figure, can the reader follow it back to the filing and the reporting period that it came from?

*Data handling* examines the information a client needs when a tool result contains data under usage or redistribution restrictions. The sample case is a mixed result, in which licensed market data is combined with a public filing. The question is whether the client can tell which of the data the restriction applies to.

These three topics are illustrations. They are not predefined deliverables, so none of them commits FSIG to producing a particular output. The list is also not exhaustive, and it will evolve as community interest develops.